A 30-day data retention requirement can apply on Claude in Microsoft Foundry even when the Azure subscription already has legacy zero data retention (Legacy ZDR). The requirement attaches to particular models, and the exception is for customers who qualify to run them with zero data retention. Your Anthropic account team is the contact who can tell you if you qualify. Anthropic's name for the models under this rule is Covered Models.